**How to recover the open workflow runs after a reconnect (Claude Managed Agents, beta)**

A client that follows dynamic workflow runs, the multi-thread jobs that an agent can start inside a Managed Agents session, usually keeps a set of open run IDs. When the connection drops, that set has to be rebuilt. The API has no endpoint that lists runs, so you rebuild it from the session's event history.

1. **List the session's events with a filter.** Set `types[]` to `workflow_run.created` and `workflow_run.status_ended`.
2. **Pair the events by `workflow_run_id`.** A run with a `workflow_run.created` and no `workflow_run.status_ended` is open. Only the second event closes a run; a `workflow_run.error` does not.
3. **Widen the filter if you need each run's state.** Add `workflow_run.status_running` and `workflow_run.status_idle` to `types[]`. For each open run, the newest status event says whether it is running or idle. A run may not have a status event yet.
4. **Go back to live tracking.** On the stream, add a run at `workflow_run.created` and remove it at `workflow_run.status_ended`.

The full filter for steps 1 and 3 holds these four types:

```
workflow_run.created
workflow_run.status_ended
workflow_run.status_running
workflow_run.status_idle
```

Read the status events with two limits in mind. `workflow_run.status_running` is not evidence that a thread is working at that moment, and a run that was paused after an interrupt might still be shown as running.

The session's own status cannot stand in for this reconstruction. A paused run does not hold the session in `running`, so the session can be idle while a run remains open. A run that your interrupt paused counts as open, and the work is unfinished for as long as the pause lasts.